**I'm new to Claude Approvals. Who's allowed to edit the rules about who must approve a pull request?**

Your GitHub permissions decide that. The rules live in a policy, which is a file in your repository, such as `.claude/approvals.yml` at the root. Anyone who can merge into the default branch can change a policy file, and Claude Approvals applies the policy files from that branch.

Policy files are protected files, so a pull request that changes one can need a person with write access. That person can be the pull request's author, though, and a machine user (an account driven by a script or an agent) counts as a person. A push directly to the default branch gets no check, so require pull requests there in GitHub.